**I figured the versioning page would tell me when a Claude model gets retired, since versions come and go. Aren't versioning and deprecation the same topic?**

They're split across two Claude Platform pages, each with its own job.

- **Model IDs and versioning** (https://platform.claude.com/docs/en/about-claude/models/model-ids-and-versions) explains how model IDs, aliases and pinned snapshots work.
- **Model deprecations** (https://platform.claude.com/docs/en/about-claude/model-deprecations) gives the lifecycle status and retirement commitments for every Claude model.

Take Claude Fable 5 as an example. A question about how an identifier such as `claude-fable-5` works belongs to the first page. A question about its status, "Active (legacy)", or its retirement, not sooner than June 9, 2027, belongs to the second. For retirement timing, go to Model deprecations.